An engineer at a coffee roasting wholesaler holds an Enterprise Admin API key but isn't an organization owner. Claude already runs in the approved Slack channels, and he is booking time with the owner to shut it off elsewhere.

Making Claude Tag off by default takes four steps, and the owner performs the first three in this order:

1. Turn off Claude Tag read-only mode, if it is on.
2. In claude.ai, turn off **Enable Claude Tag in Slack** on the **Slack** page of Claude Tag settings.
3. Turn read-only mode on, so people can't turn Claude on by hand.

Step four uses the Claude Tag API (beta, Claude Enterprise organizations only): audit channels and workspaces, and clear each stored `true` for `enabled` outside the approved channels. Run the procedure once, and only after the approved channels are on, because it turns Claude off in channels in use.